Seeing the same event arrive twice is expected behavior when a client retries after a partial failure while reading activity records from Anthropic's Compliance API. Nothing is skipped in a correctly paginated traversal, since each activity is returned at least once, but uniqueness of delivery is not promised. This guarantee is called at-least-once delivery, and it is how the Activity Feed should be treated. The integration handles it by using the activity `id` as its deduplication key.